Prompt caching on Claude Haiku 5.5 is priced by prompt size, in USD per million tokens (MTok). With prompts up to 100,000 tokens, writing a prompt prefix to the 5-minute cache costs $0.125, writing to the 1-hour cache costs $0.20, and a cache hit (a read, which also refreshes the prefix) costs $0.01. With prompts over 100,000 tokens, those rates are $0.625, $1 and $0.05. Claude Haiku 4.5 lists one set of caching rates: $1.25, $2 and $0.10.